**Q: I've taken over a professional Instagram account and want a broad review before going deep. My understanding is that the Instagram Insights – Automations.app plugin has a general audit skill covering several metrics at once. Correct?**

Correct. The skill is instagram-insights-audit, and it audits Instagram professional account analytics. The Claude marketplace listing gives it four areas: reach, engagement, content performance and follower growth. Other skills in the Instagram Insights – Automations.app plugin have narrower subjects. For example, instagram-carousel-performance evaluates carousels, and instagram-audience-growth reports on followers and audience activity. The audit skill is read-only like the rest of the nine, and it draws on authorized exports or data already available in your host.